Before Monday's forecast call, the founder of a small software company has three worries. Some deals may be slipping, he can't tell whether the right people at each customer are still involved, and he doesn't know what his two account executives should do next.

Those three worries match the kinds of questions that the Backstory plugin lets users put to Claude. Its Claude marketplace listing invites users to "Ask about pipeline risk, stakeholder engagement, or next steps." Pipeline risk covers his slipping deals, stakeholder engagement covers who is taking part on the customer's side, and next steps covers what should follow.

The questions can be asked because Backstory connects Claude to the team's deal and account history, which includes every email, meeting, call, and CRM (customer relationship management) record. With the plugin added to Claude, the founder can raise each of the three topics about his deals and accounts.